Before a Claude Managed Agents session can be given persistent memory, you need an identifier of the form `memstore_...` to pass when attaching a memory store (beta). The agent also needs to know what the store holds, and it learns that from the store's `description`. Both come from one Python SDK call, `client.beta.memory_stores.create`, which accepts the `description` together with a `name` and returns a store carrying the `id`:

```python
store = client.beta.memory_stores.create(
    name="User Preferences",
    description="Per-user preferences and project context.",
)
```